**My event handler for a Claude Managed Agents session logs `agent.thinking` events, but there's no reasoning text in them. Am I parsing the wrong field?**

Your parser is fine, because there is no such text to find. Extended thinking is on by default in Managed Agents sessions, and the `agent.thinking` event exists only to signal that thinking is in progress. It carries no thinking content.

Treat the event as a progress indicator. A UI could show a "thinking" spinner when one arrives, for example. Any code that tries to extract, store or display the model's reasoning from `agent.thinking` will have nothing to work with, so remove that branch from the handler.